**We acquired some assets under leases this year and issued stock for an acquisition. My understanding is that non-cash deals like these get disclosed separately. Does Anthropic's financial-statements skill agree?**

Yes. The skill, which belongs to the finance plugin in the knowledge-work-plugins GitHub repository, says in its GAAP notes on the cash flow statement (ASC 230 / IAS 7) that non-cash investing and financing activities are disclosed separately. Its two examples are the cases you describe: assets acquired under leases and stock issued for acquisitions. The same notes add another disclosure requirement. Interest paid and income taxes paid must be disclosed, and the skill allows either location for them, on the face of the statement or in the notes.